In a Claude Models API response, the path `capabilities.thinking.types.disabled` covers one request setting, the one that turns thinking off:

```json
{"thinking": {"type": "disabled"}}
```

Anthropic introduced the field on October 5, 2026. From that date, the list endpoint `GET /v1/models` and the single-model endpoint `GET /v1/models/{model_id}` both reported whether each model accepts the setting.